An indie game developer runs two helper agents in one program. He wants the one that sorts bug reports on a particular model, and the one that plans refactors on whatever model its parent is using.

Each subagent in the Claude Agent SDK can override the model through the `model` field of its `AgentDefinition`. The value is either a full model ID or an alias such as `'fable'`, `'opus'`, `'sonnet'`, `'haiku'` or `'inherit'`. With `'inherit'`, the subagent runs on the model of the agent that spawned it. When the field is left out, Claude Code chooses by following the subagent model order. In Python:

```python
agents = {
    "bug-sorter": AgentDefinition(
        description="Sorts bug reports by area.",
        prompt="You sort bug reports.",
        model="haiku",
    ),
    "refactor-planner": AgentDefinition(
        description="Plans refactors.",
        prompt="You plan refactors.",
        model="inherit",
    ),
}
```